The Claude Cookbook guide "Summarization with Claude" (August 2024) concludes that building a perfect summarization system, along with an evaluation framework for it, is an art. Success, in its view, requires a combination of the methods it covers. Those methods include prompt design, examples, guided summarization, strategies for long documents and several kinds of evaluation. On the evaluation side, the guide mixes automated metrics, regular expressions and task-specific criteria, and tailors the mix to the summarization task at hand.